**Q: How do I add an external key config in the Claude API, and how do I see the ones we already have?**

Both operations use the same path in the Claude API's beta reference, and the HTTP method picks the action:

```
POST /v1/organizations/external_keys
GET /v1/organizations/external_keys
```

The `POST` request is the Create External Key endpoint. It creates an external key config, and the new config is owned by the organization of whoever makes the call. The `GET` request is List External Keys, which returns the external key configs in the caller's organization. These configs are a separate resource from API keys, which live under `/v1/organizations/api_keys`.